The tool names `recall`, `remember` and `memories_about` share a Claude Marketplace listing with `list_repositories`, `list_workspaces`, `set_workspace`, `graphify_impact`, `impact_and_risk` and `graphify_tests_for`. Together they make up nine of the 24 tools in one plugin that lets a user assess change impact and recall repository knowledge from inside Claude. All nine belong to the Graphify plugin.